Thumbs-up ratings in a houseplant-toxicity chat are split by the model that answered. The Python backend calls Claude Fable 5.2 (`claude-fable-5-2`) with the Claude API's beta server-side `fallbacks` parameter, and it credits the backup model only when a `fallback` content block appears. The backup's tally comes out low.

Those blocks mark switch points only. Sticky turns, which the fallback model serves without a switch marker, carry none. The signal that covers them is in the usage data:

```python
fallback_ran = any(
    entry.type == "fallback_message" for entry in response.usage.iterations or []
)
if fallback_ran and response.stop_reason != "refusal":
    print(f"Served by {response.model}")
```

Both conditions are needed. The first shows that a fallback model ran. The second excludes the case where that model refused as well, in which the whole chain declined and there is no answer to credit to `response.model`.